Better logging in the client came to the Anthropic Java SDK's AWS module on 2026-05-11. Someone checking when that logging improvement landed will find it filed as a client feature in the module's changelog, next to the addition of the Claude Platform on AWS client. Both changes belonged to anthropic-java-aws version 0.3.0.